**Design note: two ways a Claude API parameter stops working**

Deprecation on the Claude API is not limited to models. Occasionally Anthropic also deprecates a request parameter, because it no longer applies to current models. A shared client layer that builds requests for several applications has to allow for two separate paths by which such a parameter can begin to fail.

The first path runs through the model. A newly released model can reject a deprecated parameter, so an application can hit an error by upgrading its model while its API version stays the same.

The second path runs through the API version. A new version can take the parameter out for all models, so an application can hit an error by adopting that version while its model stays the same.

`temperature`, `top_p` and `top_k` illustrate both paths:

| Path | Condition | Result |
| --- | --- | --- |
| Model | API version earlier than `2026-10-21`, non-default value, Claude 4.7 and later models or Claude Mythos Preview | 400 error |
| API version | Version `2026-10-21`, any of the three parameters sent | 400 error |

For our client layer, this rules out deciding by model name alone whether to send these parameters. A per-model check would handle the first row and miss the second. A check on the version alone would make the opposite mistake, letting a non-default `temperature` through to a Claude 4.7 or later model on an older version. The layer will drop the three fields from its interface, which avoids both rows.